**Changing the 6-year default for on-device session records**

When an organization sets a finite custom conversation retention period in claude.ai (**Organization settings**, then **Data and privacy**), that period also governs transcripts of sessions on users' own machines, such as those in Claude Code or Cowork. With no finite period set, the storage time is 6 years. These rules hold unless zero data retention excludes the session from capture or HIPAA readiness sets storage to 30 days. In Anthropic's Compliance API these records are called local session transcripts.